# Requirements for the application that drives a session

An application built on Claude Managed Agents (beta) runs the agent's custom tools and answers calls that are paused for approval. Permission policies depend on it doing both correctly.

**R1. Set a policy on every custom tool.** The default, `always_allow`, passes each call to the application unchecked. Use `auto`, where the server allows, denies or pauses the call. Use `always_ask`, which holds it for approval, when the effects cannot be undone or relayed end-user text alone should not trigger it.

**R2. Execute only allowed calls.** The application runs custom tools itself, so it has to act on each call's outcome.

**R3. Gate money on a person.** A tool for payments, withdrawals, transfers or payouts is set to `always_ask`, never `always_allow` or `auto`. If it is a custom tool, the application does not run a call until a person has approved it.

**R4. Review before allowing.** Allowing every paused call without showing it to anyone is equivalent to `always_allow`.

**R5. Never leave a pause unanswered.** A paused session waits indefinitely, so in unattended runs the application answers the call or interrupts the session. With async tools, a waiting call does not halt the agent's other work.

**R6. Treat returned URLs as potentially fetchable.** `web_fetch` opens only URLs that have appeared in the session, and custom tool results can supply them. In a session with async tools, Claude calls custom tools from scripts, and a returned URL can count once Claude has read that the script ended and has then written the whole URL in a message or a later script. A tool that only repeats script-built input is no exception. Results marked `is_error: true` do not count.